# Troubleshooting: a C# Managed Agents stream misses events or stops at the wrong time

These entries cover the Claude Managed Agents session event stream (SSE) in the C# SDK, where the methods are beta and under `client.Beta.Sessions.Events`.

**Early events never appear.** A stream only delivers what happens after it connects, and plain `StreamStreaming` delays connecting until the first read. Open it this way, before sending the user message:

```csharp
using var stream = await client.Beta.Sessions.Events.WithRawResponse.StreamStreaming(session.ID);
```

**The loop quits at the first error event.** A `BetaManagedAgentsSessionErrorEvent` is not the signal to stop. Log its type and continue; should the session give up, an idle or terminated event comes afterward.

**The loop quits on a requires-action idle.** Not every idle is final. An idle whose stop reason is `BetaManagedAgentsSessionRequiresAction` leaves the loop running. Any other idle ends it, as does a terminated event.

**The turn went idle and the cause is unclear.** Print the stop reason together with `StopDetails`, which can reveal a refusal.

**The program exits normally with the turn unfinished.** The stream itself can close before the turn is over, and `await foreach` then simply completes. A `done` flag separates this from a real ending, and an unset flag means a reconnect is needed.

```csharp
bool done = false;
await foreach (var e in stream.Enumerate())
{
    switch (e.Value)
    {
        case BetaManagedAgentsSessionErrorEvent error:
            Console.Error.WriteLine($"Session error: {error.Error.Type.Raw()}");
            break;
        case BetaManagedAgentsSessionStatusIdleEvent idle:
            Console.WriteLine($"Idle: {idle.StopReason.Type.Raw()} {idle.StopDetails}");
            done = idle.StopReason.Value is not BetaManagedAgentsSessionRequiresAction;
            break;
        case BetaManagedAgentsSessionStatusTerminatedEvent:
            done = true;
            break;
    }
    if (done) break;
}
if (!done) throw new IOException("The stream ended before the turn did; reconnect.");
```

Message and tool cases are omitted from this snippet.